**The `/readyz` check after key revocation**

`/readyz` is the endpoint that shows whether Claude Code's self-hosted Agent Proxy is ready. After you revoke an old Agent Proxy key, request it on the proxy's machine and check that the status code settles on `200`:

```bash
curl -s -o /dev/null -w '%{http_code}\n' http://127.0.0.1:8081/readyz
```

Kubernetes offers an alternative for pods that use `/readyz` as their readiness probe. List the pods, and check that each one is ready two minutes after the old key was revoked.